**Exit 1 versus exit 2 or higher on a duplicate workload**

Exit 1 and exit 2 or higher from a Claude Code `spawn-runner` hook differ in timing when the workload already exists for a re-opened session, meaning one messaged after its on-demand runner exited. With exit 1, **Queued** changes to **Failed** after 10 such requests in a row. With exit 2 or higher, the change is immediate. The spawn error is the hook's stderr tail, or, if stderr was empty, `exit` plus the code, such as `exit 1` or `exit 2`. Self-hosted environments are in public beta on Team and Enterprise plans.